**Which KYC Screener tier reads the untrusted documents**

Untrusted onboarding documents have to be read by some part of the KYC Screener managed-agent template in Anthropic's `anthropics/financial-services` repository. The tier given that job works with just two tools, `Read` and `Grep`, and without any connector. It passes back its results as length-capped, schema-validated JSON. In the template's three-tier isolation, that tier is named `doc-reader`.